**I'm writing typed models for our Claude API client. What kind of object should I expect back after looking up an invite by ID?**

Expect an `OrganizationInvite` object. That is the return type of the Claude API's Get Invite endpoint, `GET /v1/organizations/invites/{invite_id}`, which retrieves one organization invite. The documented example of a 200 response is one JSON object at the top level, with fields such as `id`, `email`, `role` and `status`. Keep two names apart when you build your model: the object is called `OrganizationInvite`, while the `type` field inside the example response holds the shorter value `"invite"`.